Empty values in `HTTPS_PROXY` and `HTTP_PROXY` tell a marketplace credential script that the marketplace's host is reached directly. Missing variables mean the host has only SOCKS proxies or that no proxy could be resolved. With a proxy in place, the two variables carry it and `NO_PROXY` holds `localhost`, `127.0.0.1` and `::1`. Claude Desktop on 3P supplies these values to the `credentialHelper` script of a plugin marketplace, except when proxy variables are already set in the environment that launches Claude Desktop.